**My Claude agent keeps failing multi-step cases in our eval, and the team says the model just isn't capable enough. How can I tell whether that's true?**

Low scores alone can't settle it, because limits in the scaffold look like capability gaps from outside. The scaffold is the machinery around the model: its tools, budgets, retry logic and templates. A missing tool, a tight step budget, a retry policy that gives up early, or a template that drops context can each produce the same failures.

Where practical, vary one layer while holding the other fixed. Keep the model the same and loosen the step budget, for instance. If scores rise, the scaffold was limiting them. The reverse test, swapping the model under an unchanged scaffold, also helps attribute results to the right layer.